Jonah maintains a small extension for Claude Code in his spare time. It calls the model from its own code, and he wants a follow-up call to carry on from an existing conversation. He also notices that a number-crunching routine he wrote has become slower.

His extension is a mod, and Claude Code 2.1.339 changed mods in both respects. The calls `$.model.complete` and `$.model.stream` gained messages, tools and a `from` option. The `from` option continues a conversation from its cached prefix, which is what his follow-up call needs.

The slowdown has a separate cause. Since 2.1.339, a mod's own code runs without a JIT (a just-in-time compiler), so heavy computation takes longer. Jonah should expect that cost wherever his mod does intensive work in its own code.